Priya, a data analyst, chose a model for Claude to consult while she was driving a Claude Code session from a Remote Control client. The next morning a new session on her laptop had forgotten the choice.

That is how the `/advisor` command behaves. It opens a picker showing the current choice, the models that can advise, and **No advisor**. Normally Claude Code saves the pick to the `advisorModel` key in `~/.claude/settings.json`, which is why people rarely edit that key by hand. A pick made from a Remote Control client, or in a session attached to a remote worker, applies to that session only and leaves the key unchanged.

To make it stick, Priya runs `/advisor` in an ordinary session on the laptop itself. The advisor is deprecated and turns off starting in January 2027.